An aquarium's exhibit-text agents are going back to a previous release, and the engineer wants a record of how long idle working folders are normally kept. The old release's settings show nothing.

In a self-hosted Claude Managed Agents restore, workspace retention (`CMA_SANDBOX_WORKSPACE_KEEP` in `.env`, or `dispatcher.retentionDays` in each sandbox values file) is set to `0` for a while, so the usual value has to be written down first. During a rollback, the old release's files can lack it or hold an older value. Read the newer release's `.env`, or run this for each release of the sandbox chart:

```
helm get values <release> --namespace <namespace>
```

A `0` may be temporary, left from a pause, rollback, or restore; if so, note the value from before it. When no value turns up, note `0` unless you're sure that nobody set one.